**Briefing: how commands map to skills in Claude for Legal**

In Anthropic's Claude for Legal repository, a skill is defined by a `SKILL.md` file, and a command is what a user types to run it.

**The convention.** A skill stored at `<plugin>/skills/<skill-name>/SKILL.md` is invoked as `/<plugin>:<skill-name>`. Its frontmatter carries `name`, `description` and `argument-hint`. Because the description acts as the trigger signal, contributors keep it under 1024 characters. Skills that exist purely for reference are marked `user-invocable: false`.

**Commands that share their skill's name.** The cocounsel-legal (Thomson Reuters) plugin is the smallest case, with a single command. `/cocounsel-legal:deep-research` runs the deep-research skill, which starts a Westlaw Deep Research run, polls it and presents a fully cited report. Likewise, `/regulatory-legal:policy-diff` runs policy-diff to compare a regulatory change with the policy library.

**A command with a different name.** `/regulatory-legal:gaps` runs the skill called gap-surfacer. It opens the gaps tracker, which shows items that were flagged and have not been closed.

**One skill behind two commands.** In the law-student plugin, the study-plan skill serves both of the following:

| Command | Skill | Purpose |
|---|---|---|
| `/law-student:study-plan` | study-plan | Builds or updates a long-term study plan |
| `/law-student:session` | study-plan | Runs a focused N-question session and updates the plan |